Nadia administers Claude Desktop on third-party (3P) for a sales organization and has centrally configured connections to an internal tool and to Gmail. The internal tool's address is open on the firewall, yet its sign-in step stalls, and Gmail doesn't work either.

These connections are managed MCP servers, the entries that an administrator lists in `managedMcpServers`. When they are configured, the perimeter firewall must allow the hosts of each entry, and the server URL is only the first of them. Nadia goes through every entry and allows:

- the host of the server URL
- the host of `oauth.authorizationServer`, if configured
- `login.microsoftonline.com`, if configured
- `gmail.googleapis.com`, for Google's Gmail server

In her case, the missing rules are the internal tool's authorization server and `gmail.googleapis.com`.